Activity Feed records from Inference hooks file checks (beta, Claude Enterprise) cover two outcomes: a file that was denied, and a file that proceeded because no verdict could be obtained. Each record indicates that a file was involved and contains no further data about it. Three outcomes produce no record at all: refusal for size, refusal without a verdict, and a file going through because Anthropic can't read whether the organization may use Inference hooks.